**Q: Can I set Claude API compaction to kick in at 20K tokens? Also, why does one turn suddenly get slow when it fires?**

No, 50K tokens is the lowest threshold the API accepts. Compaction replaces a conversation's earlier turns with a summary so a long multi-turn task doesn't outgrow the model's context window. The slow turn comes from how threshold-triggered compaction works: the request that crosses the threshold writes the summary first and only then answers, so the time spent writing the summary is added to that user's turn. To keep that wait off the user's turn, use on-demand compaction, where a separate request returns the summary, and send that request in the background.